**What do I pass when creating a user profile in Python, and what comes back?**

*I'm new to the Claude API and building a small gateway that resells access. I gather each customer needs a user profile so their requests are attributed to them. What goes in the call?*

With the Python SDK, a typical call looks like this:

```python
profile = client.user_profiles.create(
    name="Example Corp",
    access_type="passthrough",
    external_user_details={"reference_id": "cust-123"},
)
```

Here `name` holds the customer company, and `external_user_details` carries a `reference_id`, `"cust-123"` in this example. Setting `access_type` to `"passthrough"` suits you, because it marks a customer that buys API access from you. For a customer that uses your product, omit it and the default `application` applies.

The call returns a profile, and `profile.id` is its `uprof_` ID. Save that on your customer record.